Client authentication and redirect URIs both need checking before a Linked billing app (Claude Platform OAuth, beta) is published. Until client authentication is set up, publishing isn't possible. Each redirect URI belongs on the homepage's hostname, read without a leading `www.`, or on a subdomain of it. With a homepage at `https://www.example.com`, that means `example.com` or a subdomain such as `auth.example.com`. The domain rules make exceptions, including local redirect URIs on `localhost`, `127.0.0.1`, or `[::1]`.